Forty anonymous rows face the developer of a museum audio-guide app, who wants to know which one is the visitor who emailed this morning about her Claude account.

He is looking, with the Admin role, at **Linked customers** on the app's **Overview** tab in the Claude Console. It lists active connections of every type. A sign-in connection, the lasting link between app and user from signing in with Claude, has the type `individual`, and its row doesn't name the user.

The match comes from the **User events** tab. Each sign-in there shows a **Connection ID** if it has one, and with the `openid` scope, **Identity** shows the `sub` from the ID token claims. He finds the visitor's `sub`, then her ID on **Overview**. Only the last 28 days of sign-ins appear. The feature is in beta, can change, and might not suit production.